Two conditions must hold before a team can charge Claude costs back by claude.ai project: the organization is on Claude Enterprise, and it has access to project tags. A Claude Console organization, or an Enterprise one lacking that access, gets a `400` error from the beta Usage and Cost Analytics API. The project tag rules extend to including chat and session tags, and parent organization keys have separate rules. The restriction covers both grouping and filtering by project tags or `claude_project_id`.